`thinking`, when its value is non-null, joins `model` and `maxTokens` as a Messages parameter that the Anthropic Java SDK reads before it sends the request to the Claude API. Normally a documented body parameter can be overridden by passing a `JsonValue`, the SDK's class for a raw JSON value, to its builder method. These three don't allow it. Because the SDK inspects them first, an override of this kind makes both `create()` and `createStreaming()` throw an `AnthropicInvalidDataException`. Set them with their documented types, as in `.maxTokens(1024L)` and `.model(Model.CLAUDE_OPUS_5_6)`.